**Can Claude fetch GDP and inflation numbers from FRED itself?**

It can, in Claude Cowork with the Claude in Chrome connector, which is how Claude reaches websites through your browser. Claude opens FRED, an economic data site, in a new browser tab and pulls indicators such as GDP growth and inflation (CPI) straight from the site.

Name the site, the indicators and the period in your prompt. For instance, after asking for revenue from your Q1 to Q4 2025 board decks, add: "Use Claude in Chrome to open FRED in my browser and grab GDP growth and inflation for the same quarters." Claude then combines those values with your own figures in one deliverable. Check afterward that the FRED values line up with the quarters you requested.